`client.files.upload` and `client.files.delete` open and close the end-to-end Claude Files API workflow in Python. Between them sits the working stage, in which each Messages API request references the stored file by `uploaded.id`.

```python
# 1. Upload once
uploaded = client.files.upload(
    file=("contract.pdf", open("contract.pdf", "rb"), "application/pdf"),
)

# 2. Put this block in each Messages API request
block = {"type": "document", "source": {"type": "file", "file_id": uploaded.id}}

# 3. Clean up when done
client.files.delete(uploaded.id)
```

Uploading and deleting are free, and content used in messages is billed as input tokens. The SDK must be 0.124.0 or later, with no beta header. The Files API is unavailable on Amazon Bedrock and Google Vertex AI.